The reach of a pause extends past the agent that you named in the request. On a self-hosted Claude Managed Agents server, a session of another agent loses its sandbox if the paused agent is running a command there, and that other agent can't start new sessions if its subagent list includes the paused one. Those attempts fail with HTTP `400` and the error code `agent_paused`. The agents exposed in this way are coordinators, so check which coordinators rely on an agent when you pause it.